`onSessionJoined` and `onSessionClosed` are methods of the Zoom Video SDK UI Toolkit, the pre-built Zoom video interface for the web. Each takes a callback, the first for reacting to a session being joined and the second for reacting to one being closed. A third method, `closeSession(container)`, closes a session. The Zoom plugin's `ui-toolkit/web` skill registers the two callbacks on the imported `uitoolkit` object:

```javascript
uitoolkit.onSessionJoined(() => {
  console.log("Session joined");
});

uitoolkit.onSessionClosed(() => {
  console.log("Session closed");
});
```